Three answers are possible when a back end asks about a customer's link to one app in the Claude Platform OAuth beta: a connection is active (`connected`), earlier connections have ended (`disconnected`), or no link was ever made (`not_connected`). The app in question is the one named in the `oauth_app_id` query parameter of `GET /v1/user_profiles/{id}`. Even the first answer doesn't guarantee that the customer is billed for a request, so keep handling for both `402` billing errors and the `403` codes on each customer-billed request. The answer arrives in `connection_status.type`.